`/vercel-logs` is the log command in the Vercel plugin for Claude Code. It does two things: it fetches the deployment logs and it analyzes them. The command belongs to a set of three that the plugin provides, the others being `/deploy` for production pushes and `/vercel-setup` for CLI initialization and project linking.

```
/vercel-logs
```